A commuter who reads serialized fiction on his phone keeps running out of chapters and wishes he could have a hand in what happens next. WRTN's character chat is built for that wish. WRTN is a consumer AI platform in South Korea and Japan that uses Claude, and its character chat lets users take part in dynamic stories instead of passively consuming web novels or comics.

WRTN's CPO and co-founder, Djay Lee, described making the switch himself in Anthropic's case study: "Before this product, I spent 20 to 50 bucks a month for web novels and webtoons. Now I just use the character chat because it writes endless stories just for you." The spending figure is Lee's own, and his stated reason for switching is that the stories are endless and written for the individual user.